Priya is the technical founder of a small freight brokerage. She has three ideas: a helper that chases paperwork for her own staff, a feature inside her booking product, and an assistant that talks to shippers. She wonders whether each one needs a different starting kit.

One starting point covers all three. launch-your-agent, published in Anthropic's GitHub repository anthropics/launch-your-agent, is a Claude Code skill that helps a technical founder build whatever they want on Claude Managed Agents (CMA). Its README names three kinds of agent as examples: an internal worker, a piece of the founder's product, and a customer-facing agent. Priya's ideas match those kinds one for one. She can pick any of them, run Claude Code inside a clone of the repository, and type `/launch-your-agent` to begin.